`anthropic.NewBetaUserMessage` builds the opening user turn for the Claude Go SDK's beta tool runner. It wraps a block from `anthropic.NewBetaTextBlock` and sits in the `[]anthropic.BetaMessageParam` slice assigned to `BetaMessageNewParams.Messages`:

```go
Messages: []anthropic.BetaMessageParam{
	anthropic.NewBetaUserMessage(anthropic.NewBetaTextBlock(
		"Search for information about the climate of San Francisco",
	)),
},
```

When Claude calls a tool in response, the handler gets `ctx context.Context` and a typed input, such as `SearchDocumentsInput`, and reads fields like `input.Query` directly.